**Getting the value 9 for audio plus transcript**

To ask for audio and transcript together from a live Zoom stream, the value is 9, the result of a bitwise OR of the two flags:

```
1|8 = 9
```

Audio is 1 and Transcript is 8. The remaining flags are 2 for Video, 4 for Share, 16 for Chat and 32 for All. These numbers are the media type bitmasks of Zoom Realtime Media Streams (RTMS), as listed by zoom-rtms, a reference skill in the Zoom Plugin in the anthropics/knowledge-work-plugins repository.